# Troubleshooting `limited` networking in Managed Agents cloud environments

These entries cover Claude Managed Agents (beta) environments with `type: cloud` whose `networking` mode is `limited`, the mode that restricts the sandbox's outbound access to listed hosts.

**Creating the environment returns a 400.** Check whether the config includes `packages`. If it does, `networking` must contain `allow_package_managers` set to `true`, or the API rejects the request.

**A request from the sandbox gets a 403.** When traffic on port 80 or 443 is refused because the host is not allowed, the 403 response identifies that host. Add it to `allowed_hosts` if the agent should reach it.

**Every outbound host is blocked.** A `limited` block with no other fields permits no hosts at all. Attached files, memory stores and GitHub repositories remain usable in the session.

**`web_fetch` hands the agent an error result.** The URL's host may be missing from `allowed_hosts`. That list governs `web_fetch` and `web_search` even though both tools execute on Anthropic's servers. A host you add for them becomes reachable from the sandbox too.

**`web_search` results are sparse or absent.** Results from unmatched hosts are dropped. With an empty `allowed_hosts`, neither tool returns any page or search result, and enabling `allow_package_managers` or `allow_mcp_servers` gives these tools no extra hosts.

**The field name looks wrong for your SDK.** The names above are the Python spellings. Java and PHP write `allowedHosts` and `allowPackageManagers`, while C# and Go write `AllowedHosts` and `AllowPackageManagers`. The MCP flag has four other forms: `allowMcpServers` in Java, `allowMCPServers` in PHP, `AllowMcpServers` in C#, and `AllowMCPServers` in Go.